# How an Owner creates an MCP tunnel and its tokens in claude.ai

These steps are for an Owner or Primary Owner in Claude Enterprise who is supporting an engineer's Kubernetes deployment of the tunnel stack. Before starting, confirm that the organization is on the Enterprise plan, is located in a supported region, and has been given access to MCP tunnels, which is requested from the Anthropic account team. Check that API key creation is turned on, because the tunnel's tokens can't be created otherwise.

1. Open **Organization settings > Tunnels** and click **Create tunnel**. Pick the name with care, as it is permanent.
2. On the tunnel's page, find **Connect tokens** and click **Create connect token**. Give it a name and choose a lifetime under **Expires in**. Copy it right away, since claude.ai shows it once, and write down the expiry date. Any tunnel client that connects with this token can receive any request for the tunnel.
3. Copy the **Tunnel ID**, which begins with `tnl_`, and the **Domain**, which resembles `abc123.tunnel.anthropic.com`.
4. If the engineer uses their own certificates, skip this step. Otherwise click **Create setup token** under **Setup tokens** and name it. Its holder can add or revoke a certificate authority on the tunnel. It is shown once and expires after 1 day, or after 7 days if you select that under **Expires in**.
5. Pass the ID and domain to the engineer. Send the tokens through your organization's secrets manager.

When the engineer is adding another install to a tunnel that already exists, open that tunnel's page in place of step 1 and name the new connect token for that install.